On an interactive fiction site, Claude occasionally declines a player's prompt. The developer wants the story to carry on from just before that moment, without the declined exchange staying in the history.

The SDK thread helper for message threads (a beta Claude API feature that stores a conversation server-side between requests) does this. His code still receives the response with `stop_reason: "refusal"` as usual. The helper doesn't keep that turn, though: it takes back the messages given to that call. The next turn goes out as a new create request, which starts a fresh thread with the conversation from before the refused turn. A new thread is needed because the API might already hold the refused turn, and a continue request can't remove it.

Streaming works the same way. If he stops reading a stream after it shows `stop_reason: "refusal"`, the helper counts that turn as a refusal.